**Q: How does a SaaS contract review in claude-for-legal wrap up, and who decides what happens next?**

It closes with a decision tree, and the lawyer chooses from it. The saas-msa-review skill in the commercial-legal plugin of Anthropic's claude-for-legal repository tells Claude to end with the next-steps decision tree defined in the `## Outputs` section of CLAUDE.md. That tree has five default branches: draft the X, escalate, get more facts, watch and wait, and something else. The skill calls those defaults "a starting point, not a lock-in" and tells Claude to customize the options to what the review just produced. In the skill's words, "The tree is the output; the lawyer picks."